The thinking `display` setting controls the payload of `thinking_delta` events, which stream the text of Claude's thinking blocks in the Claude API.

| `display` | Payload |
| --- | --- |
| `"summarized"` | Summary text, which some models send only after the reasoning ends |
| `"omitted"` | An empty string, sent in at least one event |
| `"updates"` | Text for progress update blocks, an empty string for reasoning blocks |
| `"titles"` | One thinking title per event that has text |